# Upgrade checklist: moving to Claude Agent SDK for TypeScript 0.3.347

Work through these items when crossing version 0.3.347.

1. **Test your Bash commands (breaking).** The release routed read-only and `acceptEdits` Bash commands to the `canUseTool` callback when they include `$`, brackets, comments, assignments, newlines or non-ASCII letters. An application in `dontAsk` mode, or one without a callback, sees them denied.
2. **Inspect any custom `spawnClaudeCodeProcess`.** Every line it emits must end in a newline, because the SDK began ignoring a last output line that has none.
3. **Delete dead types.** `SendFeedbackInput` and `SendFeedbackOutput` were removed along with the `SendFeedback` tool.
4. **Fix `/code-review` parsers.** The findings list dropped the word Important and its emoji. Any finding not labeled Nit, Pre-existing or Ungraded is to be treated as important.
5. **Recheck rewind reporting.** `rewindFiles()` was changed to leave two kinds of file untouched: a file whose backup failed, and files created since. Both count in `skippedLinks`, and neither counts in a dry run's `filesChanged`. The new `skippedForFailedBackup` value, returned on dry runs too, is the number of files left alone because of a failed backup.
6. **Reread expiry warnings.** `credential_expires_at` on result messages was extended to an Enterprise Admin Console sign-in. It reports whichever ends sooner, that sign-in or the login.